**Which query parameter fills which field of a new cloud session**

To have text waiting in the input box when a Claude Code cloud session form opens at claude.ai/code, add `prompt` to the URL, or its alias `q`. For repositories that are already chosen, list their `owner/repo` slugs separated by commas in `repositories`, which can also be written `repo`. Choosing the environment ahead of time takes either its name or its ID, passed in `environment`. URL-encode whatever you pass to any of the three.